**A cloud workspace that can install packages**

A developer is building a tool that upgrades dependencies in customers' sample projects. The agent needs somewhere to work where package managers function, and she would like to avoid opening the network completely.

Managed Agents on Claude Platform uses an environment for this, an object that sessions reference by ID. In the Anthropic Python SDK it is created through the beta namespace:

```python
environment = client.beta.environments.create(
    name="my-dev-env",
    config={
        "type": "cloud",
        "networking": {"type": "limited", "allow_package_managers": True, "allow_mcp_servers": True},
    },
)
print(environment.id)  # env_...
```

The `config` sets the type to `cloud`. Its `networking` block selects the `limited` type and allows both package managers and MCP servers. The returned `environment.id` begins with `env_`, and she passes it as `environment_id` when she calls `client.beta.sessions.create`.